**The inference call as the unit of local session retention**

An inference call is one Claude API request that a client makes during a session. The Compliance API (Claude Enterprise) captures a local session, one run on a user's machine, as a series of these calls and applies retention to each individually. In a long-running session the oldest calls expire first while newer ones remain. After the final call ages out, the session is no longer returned. Retention alone governs visibility: local sessions have no server-side lifecycle status, so their objects include no `status` field.